Prompt instructions in Claude Managed Agents (beta) can guide how a workflow run, the background execution of an agent-written multi-agent program, carries out its work. They can describe the split: one agent per contract, a second agent reviewing every contract, and anything that fails review redone and reviewed again. They can cover failure: one failing agent must not fail the run, the unread contract is listed as not covered, and the gaps are reported at the end. They can also set a duration, as in "Give the run a one-hour time limit." Runs require the `multiagent_20261001` type, which Amazon Bedrock lacks.